**If I turn on fast mode in the Claude API, does it use my normal rate limits? How would I monitor it?**

Fast mode requests, those that set `speed: "fast"`, are governed by dedicated rate limits separate from the standard ones. This is true for every model that has fast mode. Going over a fast mode rate limit gets you a 429 error carrying a `retry-after` header, which tells you how many seconds to wait.

You can look up your limits on the Rate limits page in the Claude Console (`platform.claude.com/spending/rate-limits`). To follow usage against them, read the `anthropic-fast-*` response headers. Note that fast mode is not available on Claude Platform on AWS.